**Timeline: How JetBrains Came to Integrate Claude Agent**

JetBrains makes IntelliJ IDEA, PyCharm and other integrated development environments (IDEs), used by more than 15 million developers worldwide. Anthropic's customer case study on the company traces how it went from one coding agent of its own to a multi-agent IDE.

**April 2025: Junie launches.** JetBrains released Junie, its first-party coding agent, meaning one that JetBrains offers as its own product. Junie is powered by Claude.

**After the launch: three signals.**
1. JetBrains observed strong developer demand for an open AI ecosystem.
2. The company's internal benchmarks consistently showed Claude's superior performance in code generation, documentation and refactoring tasks. These were JetBrains' own tests, and the case study names no Claude model version for them.
3. Claude Code gained traction as a leading standalone agent.

The case study presents these signals together as the reason the path forward became clear.

**The integration.** JetBrains added Claude Agent as the first third-party coding agent available directly inside its IDEs. Using it required no additional plugins or subscriptions.

**The stated direction.** The case study calls the integration JetBrains' first step toward an open AI ecosystem within its IDEs. JetBrains described it as "just the beginning of opening up our AI ecosystem" and said of what would follow: "Developers will have the freedom to work with various agents, all seamlessly integrated into their IDE. No extra plugins to install. No extra subscriptions to manage."